Renaming things is risky, thinks the Go developer at a solar installer who maintains the tool that edits Claude's Slack setup. Must she resend the written guidance on every edit, and will its trailing blank lines survive?

With the Update Bundle request of the Claude Tag API, a Bundle's instructions change only when the `instructions` field is sent. In Go and C# the field is `Instructions`. Leaving it out changes nothing, so unrelated edits can omit it. When it carries text, that text replaces the stored instructions with no trimming, so leading and trailing white space stay.

```json
{
  "instructions": "Quote panel output in kilowatts.\n"
}
```

Sessions that are already running keep the instructions they started with. The Claude Tag API is in beta, for Claude Enterprise organizations only.